**Manual (@claude steward)** is the repository setting to choose when you first set up PR Steward, the Claude Ship agent that works on failing checks, merge conflicts, and review comments in GitHub pull requests. PR Steward has no spend limit of its own until you set one, and it is billed on token usage through the organization's usage credits. The agent is in public beta on Team and Enterprise plans, and it comes second in setup, after Code Review.